Staff at an architecture practice complain that Claude asks them to sign in more often than it did last month. The IT generalist suspects the enterprise account session duration was shortened. The Compliance API tracks that setting. He pages through `GET /v1/compliance/activities` for `ClaudeOrganizationSettingsUpdated` activities and searches each `updates` array for the type `account_session_duration_seconds`:

```json
{
  "type": "account_session_duration_seconds",
  "previous_value": 86400,
  "current_value": 28800
}
```

Both numbers are expressed in seconds, not minutes or hours. In this example the duration went from 86,400 seconds (24 hours) before the change to 28,800 seconds (8 hours) after it. Dividing by 3,600 gives hours for a note to the staff. Either field is optional and can be null, so any conversion script must skip the arithmetic when no number is there.